**Q: I ran three browser calls from one Claude turn. Can I fold them into a single `tool_result` that summarizes what happened?**

No. The Claude API rejects your next request if any call from the browser use tool (`browser_toolset_20260801`) goes unanswered, and one summary answers only one call. Put three `tool_result` blocks in a new `user` message, one per `tool_use` block. Each sets `tool_use_id` to that block's `id` and echoes its `toolset_name`. A short acknowledgment is enough for a click:

```json
{
  "type": "tool_result",
  "tool_use_id": "toolu_01D7FLrfh4GYq7yT1ULFeyMV",
  "toolset_name": "browser",
  "content": [{ "type": "text", "text": "Clicked element ref_3." }]
}
```

The one-result-per-call rule also covers calls that failed or that you skipped after a failure; those results carry `is_error: true`.